**Streaming with less memory in TypeScript**

When memory use matters more than convenience, the Anthropic TypeScript SDK has a lighter way to stream. The helper `anthropic.messages.stream()` builds up a message object as events arrive. The lighter route skips that accumulation and simply hands over the stream's chunks as an async iterable, which a `for await` loop consumes. To take it, pass `stream: true` to the create call, as in `anthropic.messages.create({ stream: true, … })`.

```ts
import Anthropic from '@anthropic-ai/sdk';

const anthropic = new Anthropic();

const iterable = await anthropic.messages.create({
  model: 'claude-sonnet-5-6',
  max_tokens: 1024,
  messages: [{ role: 'user', content: 'Describe a lighthouse.' }],
  stream: true,
});

for await (const chunk of iterable) console.log(chunk);
```